An organization's policy can stop a Claude Code user from using a plugin marketplace (a catalog from which Claude Code installs plugins). The user may then report to an administrator that the marketplace is blocked, quoting the words Claude Code displayed: `blocked by enterprise policy`. That wording points to an organization policy setting as the cause, and it is among the first symptoms to check when plugin policy behaves unexpectedly on a machine.